**`memory_enabled`**

`memory_enabled` is a Boolean setting returned by the Claude Compliance API endpoint `GET /v1/compliance/organizations/{organization_id}/settings`. It reports whether Claude remembers context from each member's own past chats, and it corresponds to the admin setting "Enable memory for your team". Searching past chats is outside its scope, so the value says nothing about whether that search is available.